`/context` is the Claude Code command that breaks down what is consuming the context window: system prompt, tools, memory files, and messages. Once a conversation has outgrown the model's context window, the command puts a warning at the top of its output:

```text
Context exceeds the 200k-token limit by 94k tokens — run /compact or /clear to continue.
```

The line states the limit, the size of the overage, and the recovery commands. In versions before v2.1.216, `/context` printed usage above 100% without any line explaining the figure or the way out.